**Version 1.2.0 of the Anthropic TypeScript Foundry SDK**

Version 1.2.0 of the Anthropic Foundry SDK for TypeScript was released on 2026-12-09. Its one feature was support for importing `package.json` from each package. The Foundry SDK is a package in the `anthropics/anthropic-sdk-typescript` repository, under `packages/foundry-sdk`. The previous feature release, 1.1.0 on 2026-10-22, had added API support for message threads.